**M365 MCP Client for Claude and required assignment**

**M365 MCP Client for Claude** is a second Microsoft Entra app that matters when a tenant uses the Microsoft 365 connector in claude.ai. An administrator who requires assignment on **M365 MCP Server for Claude**, the app behind the remote connector for Claude Desktop on 3P, should make the same change on **M365 MCP Client for Claude** if people in the tenant also use the connector in claude.ai. The change consists of assigning the users or groups and setting **Assignment required?** to **Yes**. Anthropic's support article "Set up the Microsoft 365 connector" describes it for that app.